If a customer caps an app at $500 USD a month, spend of $400 is the point at which Anthropic writes to the customer, because that is 80 percent of the cap. The recipients are the organization's members with the Admin or Billing role. The same people hear from Anthropic when the app is connected and when the customer unlinks it. These messages are part of Linked billing, a beta on the Claude API.